**We have a pile of meeting recordings that Zoom manages for us, and I'd like fresh transcripts. I assumed the approach was to leave them where they are and point Scribe at them. Is that right?**

That isn't the path the Zoom plugin describes. According to the `scribe` skill in the partner-built Zoom plugin (`anthropics/knowledge-work-plugins`), Zoom-managed recordings are re-transcribed with Zoom AI Services Scribe after you export them to your own storage. The export comes first, and the transcription follows.

For stored Zoom recordings, the skill chains two of the plugin's skills together: `rest-api`, the Zoom REST API reference at `../rest-api/SKILL.md`, plus `scribe` for the transcription work.